Root access on every SPIRE host hasn't prepared the infrastructure engineer at a camping-gear rental company for one question from her manager: what access does she need on Anthropic's end to connect the trip-packing assistant to the Claude API?

Workload Identity Federation (WIF) with SPIFFE builds on three Anthropic concepts she should know before starting: service accounts, federation issuers and federation rules. In `discovery` mode, the trust domain's OIDC discovery URL is what she registers as a federation issuer. The federation rule is written to match the assistant's SPIFFE ID, the `spiffe://<trust-domain>/<path>` URI in its token's `sub` claim.

Her request to the manager is specific: permission to create service accounts, federation issuers and federation rules in the Claude Console for the company's Anthropic organization. All three are part of the prerequisite.